**Reconnecting files to a migrated session or project**

To get files back into a project or session that arrived in Claude Enterprise without them, a Claude Desktop user reattaches the folder, since the move from the cloud provider left the files where they were. When Claude won't accept that folder, IT can say which locations are permitted, and the user relocates the files there. These steps resolve a missing folder after migration.